**Annotated cost report: what to disclose after optimizing a Claude API data-migration agent**

A cost report should let a reader see the charges and risks behind each saving. These entries come with notes on why each line is there.

**"Compaction enabled for multi-hour migration sessions only."** Compaction is the server-side edit that summarizes a conversation and continues from the summary. It pays only where a session is long enough to need it. In Anthropic's measurements a long run lost roughly a third of its bill and a short run saved nothing.

**"Totals include `usage.iterations`."** Producing the summary is a billed call like any other request, and it appears in that field.

**"On-demand form selected."** Where a platform offers on-demand compaction, it is preferred to the token-threshold form.

**"Custom `instructions` name the state to keep."** A custom string takes the place of the default summarization prompt and is not appended to it. It must therefore ask for the task-critical state itself, here the tables already migrated and those remaining.

**"Client fallback: one summary message."** The agent's model runs the preserved-thinking check, which compares the conversation as sent. A client-built summary is valid there if it replays nothing earlier. The other valid client option, pruning and then dropping all later thinking blocks, was declined because it gives up that reasoning.

**"Shorter `system` prompt applied to all sessions; in-flight cost noted."** Limiting such edits to new conversations is the right course where a harness can do it. This harness cannot, so the report states what open sessions paid: a restarted prompt cache and invalid thinking blocks in their history.